Suppose your prompt already works, runs as one call to the Messages API, and has no graded eval (a test on your own cases that returns a number to decide from). That situation matches the audience of the Claude Academy course "Introduction to Evals." Someone who wants to evaluate an agent or measure latency will not find that material there, because the lessons keep to single-call prompts.